**Do my existing tool results need `status: "completed"` added?**

We have lots of code that returns `tool_result` blocks to the Claude Messages API with no `status` field. Now that we're trying async tools, must I update all of it to mark calls as done?

No change is needed. `status: "completed"` says that the call has ended, and a block carrying neither `status` nor `is_error` means exactly that too. Watch one consequence: a first result with no `status` is final whatever its `content` says, so writing "still working" in the text doesn't keep the call open for late results. To keep it open, set `status: "running"`, which needs the wait tool (`wait_20261101`) and Claude Opus 4.8 or a newer model. Batch processing doesn't allow the `status` field on `tool_result` blocks.